"Nice spread of topics," says the cover note on 50 test questions for a Claude-powered aquarium-care assistant. The shop owner who must approve them cannot tell what the note is based on.

The `/claude-api build-eval` workflow asks that any observation about an eval's input set, the examples used to run and grade the app, be quantitative. Remarks cite counts, named cases or measured scores, and impressions such as "looks reasonable" are left out.

A rewritten note for this shop could read: "50 cases: 31 freshwater, 17 saltwater, 2 pond. Cases `salt-04` and `salt-09` ask nearly the same thing." The owner can react to those specifics, perhaps by asking for more pond questions. The note accompanies the inputs and does not replace them, since the owner still reads the actual cases before saying yes.